The `--plugin-dir` flag, when placed after `agents` in the `claude agents` command, gained a wider effect in Claude Code v2.1.200. Agent view began applying it to its own subagent and skill autocomplete in the dispatch input, as well as to dispatched sessions. Agent view is the research-preview screen for background sessions, and the dispatch input is the field where a new task is described. The flag had been accepted by `claude agents` since v2.1.142.